Anthropic's guide "The AI investment firm" says that most investment firms now use AI, and that the ones getting the most from it organize their work around six best practices. These firms record baselines, test agents on the team's work, write down methods as skills, redesign roles for human-agent work, have Claude write the code for calculations that must be exact, and switch to a new model once it matches the current one on evals. In the guide, skills are sets of instructions that Claude follows, and evals are scored tests of an agent's work.